A skill in Claude is a set of instructions for one kind of work, such as a Monday status deck or a monthly board update. For artifacts, the docs, decks and other work Claude builds beside the chat, a skill stores your format and your checks. You save them a single time, and Claude follows them whenever you ask for that work again.